**Do `config/tunnel-client.yaml` and `config/mcp-proxy.yaml` have to agree? Claude Enterprise MCP tunnel on Docker Compose, and the proxy logs `no route for host`.**

Yes. On Docker Compose, each name listed under `servers` in `config/tunnel-client.yaml` needs a route in `config/mcp-proxy.yaml`. When the proxy logs `no route for host`, go down the `servers` list, find every name that has no route, and add one for it in `config/mcp-proxy.yaml`. Both paths are in the install's deployment directory, which is where Docker Compose commands for the tunnel run. After the edit, apply the change.